The IDs for an Idira Secure Workload Access (SWA) workload's Anthropic SDK environment variables come from a test snippet, which the Claude Console shows once it has created the federation rule. Issuer and rule values are identical whether typed into the Console or submitted to the Admin API. To reach that snippet, go to `platform.claude.com/keys/workload-identity` (the Workload identity page) and choose **New provider** followed by **Custom OIDC** in the wizard that the **Connect workload** button opens.